Say a Claude Managed Agents agent may search and read files freely, but every file edit should wait for approval. The fix is an object that names the tool and states what differs, using `enabled`, `permission_policy` or both, with a `type` field also part of the shape. Valid names are `read`, `write`, `edit`, `glob`, `grep`, `bash`, `web_search` and `web_fetch`, and the two web tools take web settings as well. Such objects belong in the `configs` array of `agent_toolset_20260401`.

```json
{ "name": "edit", "permission_policy": { "type": "always_ask" } }
```